While debugging Claude login on a laundromat machine-reservation app, a developer copies a redirect link out of the logs, goes to lunch, and plans to open it afterward to continue testing.

The link will have outlived its reference by then. The app uses a pushed authorization request, the Sign in with Claude (beta) option in which the back end posts login values to `/v1/oauth/par` on `auth.claude.com`. The reply has HTTP status 201 and states the lifetime:

```json
{
  "request_uri": "urn:ietf:params:oauth:request_uri:EXAMPLE",
  "expires_in": 600
}
```

The `request_uri` is a short-lived reference that the browser carries, along with the client ID, in place of the values. It is valid for 600 seconds, which is ten minutes. After a longer break, the developer should click the sign-in button again, since each click pushes a new request and yields a fresh `request_uri`.